Luis, a freelance iOS contractor, is adding Zoom-based customer support to a gym chain's app. He wonders whether his code has to tell the support library when the member switches away from the app, comes back, or closes it.

It does, according to the `contact-center/ios` skill in the partner-built Zoom plugin for Claude. Among its hard guardrails for the Zoom Contact Center SDK for iOS is that the app must forward lifecycle calls to the SDK. The skill names four:

```
appDidBecomeActive
appDidEnterBackgroud
appWillResignActive
appWillTerminate
```

The second name is spelled `appDidEnterBackgroud` in the skill, without the "n" that the word "background" has. Luis should check that all four calls are forwarded. App lifecycle bridging is one of the uses that the skill's description lists.